An effort level set by `--effort`, by settings or even by managed settings can be replaced on a running TypeScript Agent SDK session, because `effortLevel` is treated as a special case. Other keys changed mid-session follow ordinary precedence: they land in the flag-settings layer, the same tier as programmatic options, on top of the values given in the inline `settings` option of `query()` at startup. The method that writes to this layer is `applyFlagSettings()`, available in streaming input mode.